The LeanData MCP for Claude gives admins control over who gets work in LeanData. Through a conversation with Claude, an admin can add members to a pool or remove them, take a sales rep out of rotation, and give a rep their turn back. The plugin also lets the admin change a rep's share, count or place.